A portfolio manager has held a shipping stock for several years. When results come out, she wants her broker's view within a day or two, and she has no use for another five pages on the company's history.

Readers like her are the audience of the earnings-analysis skill in the earnings-reviewer agent plugin of Anthropic's GitHub repository anthropics/financial-services. The skill defines an earnings update as a fast-turnaround report for clients already familiar with the company. It is to be published within 24-48 hours of the earnings release, a turnaround of 1-2 days. Its focus is what is new: whether the company beat or missed estimates, the key metrics, updated estimates, and the impact on the investment thesis. The skill tells Claude to focus on new information only and not to rehash company background extensively.